**Q: Suppose I misremember a statute number or a deadline while setting up the law-student plugin. Does the mistake go straight into my profile?**

The `cold-start-interview` skill in Anthropic's anthropics/claude-for-legal repository tells Claude to verify first, where it can. If your answer includes a rule citation, statute number, case name, deadline, threshold, jurisdiction or registration number that Claude can sanity-check, the check comes before the value is written into the configuration.

A conflict with Claude's understanding, or with something you pasted, is raised for you to settle: "You said the threshold is X; my understanding is Y — can you confirm which goes in the profile? `[premise flagged — verify]`" The skill's reason is that a wrong fact written into CLAUDE.md, the plugin's configuration file, propagates into every future output.